# Worked example: adjacent families for `NEXUS HOME`

Anthropic's claude-for-legal repository includes `/ip-legal:clearance`, a skill for first-pass trademark triage that never concludes a mark is clear. Before concluding a run, the skill requires an adjacent families sweep. Adjacent families are category-conventional substitutes that a reasonable competitor would consider when the direct mark is unavailable. The stated reason is that a check limited to exact and near-exact matches misses the marks a competitor adopted because the proposed mark was taken.

The skill illustrates the idea with `NEXUS HOME`, a mark for a smart-home hub, and lists these families at minimum:

| Kind of family | Examples |
|---|---|
| Category synonyms for NEXUS | `HUB`, `NEST`, `CORE`, `LINK`, `CONNECT`, `BRIDGE`, `CENTRAL`, `GATEWAY` |
| Assistant-style names in the same product category | `ALEXA`, `ECHO`, `SIRI`, `GOOGLE HOME`, `CORTANA`, `HOMEY`, `HOMEBASE` |
| HOME / HOUSE / SMART variants | `SMART HOME`, `HOUSEHOLD`, `HOUSE`, `ABODE`, `CASA`, `DOM` |
| Phonetic twins on the root | `NEXIS`, `NEKSUS`, `NEXXUS`, `NECTIS`, `KNOXUS` (depending on how the word sits in the market) |

For any proposed mark, Claude is told to identify 3–5 families, show them in a block in the Similar Marks section of the output, and ask the user to confirm the list or add to it.

The next move depends on the tools available. With a trademark search tool connected, Claude re-runs the search for every confirmed family, covering exact matches, phonetic matches and, where relevant, the translation of a foreign equivalent. Those results go into the Similar Marks table with the `Adjacent family` source noted. Without a connector, Claude says so and lists the families as next-step input for a full professional search. Skipping the sweep silently is not permitted.